**Got a data table and some bullets. Can Claude turn them into charts I can still edit?**

Yes. Claude for PowerPoint turns raw data into native PowerPoint charts and diagrams, which you can edit directly because they are not static images. Example prompts include:

* "Convert these bullet points into a process flow."
* "Create a bar chart from this data table."
* "Add a pie chart showing market share breakdown."

If the table came from an external source, keep in mind that data imports can contain prompt injections, meaning hidden instructions that try to trick Claude into unintended actions, so use only files you trust. Check the resulting chart before finalizing the deck.